**A release held up by a rule that doesn't exist**

Release day for a craft brewery's batch-tracking app slipped because the developer believed that its new recipe-scaling assistant had to display the AI vendor's name, and no one had designed a spot for it.

No such requirement is holding the release back. For partners integrating Claude Managed Agents (beta), use of Claude branding is optional, so the assistant can ship under the brewery app's own name.

The rules come into play once the product references Claude. Allowed forms are "Claude Agent" (preferred for dropdown menus), "Claude" within a menu already labeled "Agents", and "{YourAgentName} Powered by Claude" for an existing agent name. Not allowed are "Claude Code", "Claude Code Agent", "Claude Cowork", "Claude Cowork Agent", Claude Code-branded ASCII art, and visual elements that mimic Claude Code. If the team adds a mention later, it picks from the allowed list.